**The 2-second pause before a first reply**

A first reply in a Claude Code self-hosted session can come up to 2 seconds late because, after the message arrives, the first turn waits for stdio MCP servers that are still connecting. Self-hosted environments, where your own runner process executes cloud sessions, are in public beta for Team and Enterprise plans. An operator whose stdio servers need a different amount of time can change the duration, though not which servers are waited for. On Claude Code v2.1.274 or later, the control is `CLAUDE_CODE_MCP_STARTUP_WAIT_MS`, placed in the runner's environment.